An events coordinator on a Claude Team plan made a photo-collection page for a conference. She notices a new file from a coworker she had added only to look, while an outside speaker reports that he can't add or open any of the uploads.

Both symptoms follow from one rule for artifacts on Team and Enterprise plans. Contributor is the access level for changing an artifact's shared data. If an artifact allows Contributors to upload files and is also shared with "Anyone with the link," almost anyone signed in to the organization who has the link can upload. That includes people added as Viewer or Commenter, which explains the coworker's file.

The speaker is blocked because people outside the organization can't upload as Contributors, and they can't open files that Contributors upload.